**Q: I've seen so many tiered math packets where the advanced kids get the fun real-world problem and my struggling kids get a page of drills. Does Anthropic's differentiation skill have anything to say about that?**

It does. Rule R2 in the math reference of the `k12-lesson-differentiation` skill, from Anthropic's k12-teacher-skills repository, says that engagement must be preserved at the Below tier, the version for students below proficiency level. Claude is told not to assign interesting real-world problem contexts to the At and Above tiers while giving procedural drill to Below. Every tier gets the same scenario and the same hook, with different supports. The reference calls this "both a rigor and equity requirement."